**Anthropic Go SDK 2.12.0: Claude Code managed settings**

Version 2.12.0 of the Anthropic Go SDK (anthropic-sdk-go), released on 2026-11-19, contained two features, and both concerned the Admin API. The first added Claude Code managed settings to the Admin API. The second added an error named `sandbox_egress_restricted` to the Admin API's plugin methods.